**Enterprise Grid organization-level channels in Claude Tag**

A Slack channel created at the Enterprise Grid organization level, rather than inside a single workspace, counts as shared across workspaces for Claude Tag. That holds even when the channel appears in only one workspace's sidebar. Claude checks for cross-workspace sharing before it replies in a channel, so an organization-level channel can trigger the shared-channel messages although it looks like an ordinary single-workspace channel.